A small engineering firm has an Anthropic API key and wants staff to use Claude in Word and Excel through a company-run proxy, without individual Claude accounts. The LLM gateway path of the Claude for M365 add-ins fits, and LiteLLM can be the gateway. This `config.yaml` points it at the Anthropic API with Claude Opus 4.7:

```yaml
model_list:
  - model_name: claude-opus-4-7
    litellm_params:
      model: anthropic/claude-opus-4-7
      api_key: os.environ/ANTHROPIC_API_KEY

litellm_settings:
  drop_params: true

general_settings:
  master_key: os.environ/LITELLM_MASTER_KEY
```

The admin sets `LITELLM_MASTER_KEY` before starting the proxy, because without a master key it accepts every request unauthenticated. `ANTHROPIC_API_KEY` should hold a credential used only for this gateway. LiteLLM is third-party software that Anthropic doesn't endorse, maintain, or audit, and the example may become outdated. The admin pins a current stable release and avoids the malware-laden PyPI versions 1.82.7, 1.82.8, and 1.107.0.